When a Claude Enterprise organization's customer-managed encryption key is unavailable, the Plugins API has a pair of error codes to report it. A client that wants to detect this condition looks for a `400` response and checks whether its `error_code` is `cmek_key_network_blocked` or `cmek_key_disabled`, since those are the two values that signal the unavailable key.